What should a reader of raw log entries do with something it does not recognize? A developer at a bicycle-rental network planned a lenient fallback: treat any unfamiliar record of Anthropic's access as the newest format known and carry on.

For the Access Transparency transparency log (beta, Compliance API), the answer is to reject it. Leaf entries, such as those in an entry bundle from `GET /v1/compliance/transparency_log/tile/entries/{index}`, begin with a version byte. A verifier refuses an unknown version byte, and it refuses any leaf whose `type` is neither `anthropic_access` nor `cmek_preserve`. New fields, new event types, and changed rules all arrive under a new version byte, so an unfamiliar byte signals rules the code does not implement. Leaves already in the log are never re-hashed, which means the handling for `0x01` and `0x02` stays valid when support for a later version is added.